Ignore, soft letter, cease-and-desist, or file: these are the four possible responses to an apparent infringement in Anthropic's claude-for-legal IP Counsel Plugin, `ip-legal`. Working out whether the matter is worth pursuing, and by which of those routes, is the job of the skill named infringement-triage, invoked as `/ip-legal:infringement-triage [context]`. A lawyer still reviews what comes back, since the plugin's outputs are drafts and not legal conclusions.